**`scroll` and `scroll_to` sound interchangeable. Do they take the same kind of target? While I'm asking, what about drags and hovers?**

They take opposite kinds. In the Claude API's browser use tool (`browser_toolset_20260801`), a target is either a viewport-pixel coordinate or a ref (an element reference like `ref_2` from `read_page` or `find`), and members fall into three groups:

- **Coordinates only:** `scroll`, `mouse_move`, `left_mouse_down`, `left_mouse_up`, and `left_click_drag`, whose `from` and `target` are both coordinates.
- **Refs only:** `scroll_to`, `form_input`, and `file_upload`.
- **Either shape:** `left_click`, `right_click`, `middle_click`, `double_click`, `triple_click`, and `hover`.

So a drag always runs between two pixel positions, whereas a hover can name an element or a point. Your `scroll_to` handler looks up a stored node, and your `scroll` handler reads `x` and `y`.